`agents/linear-assistant.md` in the Linear × Claude Managed Agents bridge quickstart sets this policy on the toolset:

```
permission_policy: {type: always_allow}
```

The reason is that the bridge has no approval surface. A tool set to `always_ask` idles the session while it waits for a confirmation, the idle webhook fires, and the bridge posts whatever partial text exists. Anyone adding an approval flow, using Linear's `elicitation` activity plus `user.tool_confirmation`, should switch the risky tools back to `always_ask`.